Footnote markers in a film history study app come from a prompt that asks Claude to type "[1]" after borrowed sentences, plus a regular expression that tries to match them to essays.

The Messages API can return that mapping as data. Send each essay as a `search_result` block (your content plus a source and title) with `"citations": {"enabled": true}`. On any Claude model, such as `claude-opus-5-6`, the text blocks of the answer that draw on the essay then carry citation references, with no special prompting:

```json
{
  "type": "text",
  "text": "The studio closed its backlot in the spring.",
  "citations": [
    {
      "type": "search_result_location",
      "cited_text": "The studio closed its backlot in the spring.",
      "source": "https://example.com/essays/backlot",
      "title": "The Last Backlot",
      "search_result_index": 0,
      "start_block_index": 0,
      "end_block_index": 1
    }
  ]
}
```

The app renders a footnote after each text block that has `citations`. A prompt asking for only JSON might yield few or no citations, and Managed Agents `agent.message` events don't include them.